The `ant` CLI and the Anthropic SDKs, such as those for Python, TypeScript, C#, and Go, send the API key whenever `ANTHROPIC_API_KEY` and `ANTHROPIC_AUTH_TOKEN` are both set. That is the wrong credential for customer-owned storage requests in Enterprise Frontier Safeguards (beta), which need an access token with the `org:admin` scope. Prepare the environment like this:

```bash
unset ANTHROPIC_API_KEY
export ANTHROPIC_AUTH_TOKEN="your-org-admin-access-token"
```